**Q: New to this. My app sends Claude fixed instructions, some context for each session, and the user's latest message. Where does each piece go so the Claude API can cache it?**

Arrange them by how often they change. Claude API prompt caching reuses a matching prefix up to a breakpoint (a block marked with `cache_control`), so the most stable material goes first:

- **Never changes**, like your fixed instructions: early in the prompt, before any breakpoint. This is the global prefix.
- **Changes per session**, like your session context: after the global prefix, cached per session.
- **Changes per turn**: at the end, after the last breakpoint.

If you put the session context ahead of the fixed instructions, each new session would alter the prefix and invalidate the cache for the instructions that follow it.